When another AI model is released, which happens often, its published scores reveal little about how it will handle a particular researcher's tasks. A repeatable test built from that researcher's own work settles the question within minutes, and a decision made beforehand says what to do if the model proves better. Building such a personal benchmark and making that decision are part of AI Fluency for Scientists (beta) on Claude Academy.